# Reading classifiers in Claude Approvals conditions

In Claude Approvals, a public beta for Team and Enterprise organizations, a classifier answers a question about a pull request, and a condition in `.claude/approvals.yml` turns that answer into something a rule can act on. Prebuilt classifiers have names such as `claude/code_review`, while custom ones start with `repo/`. A condition can address a classifier in five ways.

The shortest form is the name alone. `"repo/change_risk <= medium"` compares the classifier's only output with a value. When a definition declares several outputs, the condition has to say which one it means by appending the output's name, as `"repo/api_review.breaking = yes"` does.

Appending `.severity` reads the worst finding still open. The scale runs `none`, `minimal`, `low`, `medium`, `high`, `critical`, and `"repo/api_review.severity >= high"` is a typical test. A custom classifier supports this form only with `findings` listed in the `tools` of its definition.

Parentheses select a run made with a given input. In `"claude/code_review(level=deep) = pass"`, the rule reads a Code Review run whose `level` is `deep`, and the other levels are `quick` and `standard`.

The fifth form concerns runs that finished with nothing to report. Comparing with `error` or `incomplete`, as in `"repo/change_risk = error"`, reads how such a run ended.

One prebuilt classifier has its own place in the policy. `claude/diff` reports how much a pull request has changed since an approval or an earlier answer: `trivial`, `same_intent`, or `different`. It is read in a condition under `reuse`, the part of the policy that says what continues to count after a push.